**`wag` credential: what must exist first**

A `wag` credential gives a self-hosted Claude Managed Agents agent a workload authorization grant (beta), meaning an OAuth token that the server obtains for it. Two developer steps come before creating one. First, declare the MCP server on the agent itself rather than on a session, giving its toolset and exact URL and omitting the `auth` field. Second, get the authorization server to allow the agent's ID, plus the ID of each subagent that calls the MCP server, for that server and scope. Repeat both for every agent that calls it.